**Turning on internet search with a three-field object**

To let Claude search the internet from a Claude API application, a developer writes one small object. It carries a type string, a name and a limit on how many searches Claude may run. With the string `web_search_20250305`, the name `web_search` and a limit of five, the Python version is:

```python
web_search_schema = {"type": "web_search_20250305", "name": "web_search", "max_uses": 5}
```

Those three keys, `type`, `name` and `max_uses`, make up the schema of the built-in web search tool. An organization has to enable that tool in its settings console first.